`display` is a field of the Claude API `thinking` object that cannot go with `"between_tools"`, the type that turns off up-front thinking on Claude Sonnet 5.5. Sending the two together produces a 400 `invalid_request_error` saying that extra inputs are not permitted. The rule for `"between_tools"` matches the rule for `"disabled"`: the type travels alone. A valid set of request fields looks like this:

```json
{
  "model": "claude-sonnet-5-5",
  "thinking": {"type": "between_tools"},
  "output_config": {"effort": "high"}
}
```